# FAQ: practical details of "AI Fluency for educators"

**How long is the course, and is anything assessed?**
"AI Fluency for educators" on Claude Academy runs about 1.5 hours and has 1 quiz.

**Can I earn a badge?**
Yes. Learners who finish the course can take a final assessment and earn a completion badge.

**How are the lessons arranged?**
There are two parts with 2 lessons in each. "Introduction and AI Fluency Framework" summarizes the framework's 4Ds (Delegation, Description, Discernment, and Diligence) as applied to student contexts. "AI Fluency applications for educators" applies the 4D framework to course design and learning materials.

**Must I use Claude.ai?**
No. Claude.ai appears in the examples, but you can follow along with any chatbot. What the course recommends is access to some AI chat tool, so that you can get hands-on practice.

**Should I be teaching at the moment?**
Having active teaching or curriculum development responsibilities is recommended. Curriculum development work therefore counts, even without classroom teaching.

**Which part deals with making learning materials?**
The second one, "AI Fluency applications for educators", where course design and learning materials are the subject.

**Who holds the copyright, and what is the license?**
The copyright is dated 2025 and is held by Rick Dakan, Joseph Feller, and Anthropic. The course is released under the CC BY-NC-SA 4.0 license.